With verification through one of Anthropic's verification programs in hand, an organization gains a model it can call on the Claude API, in Claude in Microsoft Foundry, and on Claude Models on Google Cloud in either the Google managed or the Anthropic managed offering, always as `claude-mythos-5-2`. The model is Claude Mythos 5.2, which unverified organizations can't use. Amazon Bedrock carries it as well, but addresses it by an inference profile ID.